The deployment template for a tide-forecast app still carries identity settings from the time when its CI jobs authenticated directly with Anthropic. The team now wants those jobs to run the `ant` CLI against Claude Models on Google Cloud (Anthropic managed), the Anthropic-operated Claude API that uses Google credentials.

Those leftovers belong to Anthropic's Workload Identity Federation. There are five such environment variables, and each takes priority over the Google Cloud settings in `ant`. The job should clear them before anything else runs:

```bash
unset ANTHROPIC_FEDERATION_RULE_ID ANTHROPIC_ORGANIZATION_ID \
  ANTHROPIC_SERVICE_ACCOUNT_ID ANTHROPIC_IDENTITY_TOKEN \
  ANTHROPIC_IDENTITY_TOKEN_FILE
ant auth status
```

With the project and workspace ID set and `ant` at 1.43.0 or later, the status output should name `Google Cloud` as the active credential. `ANTHROPIC_API_KEY`, `ANTHROPIC_AUTH_TOKEN` and `ANTHROPIC_PROFILE` outrank the Google Cloud settings in the same way and must be unset too.